**Q: Just checking my understanding: in the clinical-trial-protocol skill, a "screen failure" is someone who already consented but turned out to be ineligible?**

That is correct. Anthropic's clinical-trial-protocol skill in anthropics/healthcare defines a screen failure, in Section 5.4 of the protocol it drafts, as a "Participant who consents but does not meet eligibility". Claude is told to cover three more points there. The protocol states that screen failures are documented with the reason for the failure. It specifies whether re-screening is allowed and under what circumstances, which means the skill sets no fixed re-screening rule of its own. It also states that screen failures are reported to the IRB (institutional review board) and in study records. The subsection has a target of 20 lines.